A month-end close package or a management report needs an explanation for each P&L or balance-sheet line that moved by more than a threshold, measured both against the prior period and against budget. Explanations of this kind are called flux commentary. In Anthropic's GitHub repository anthropics/financial-services, that work is handled by a skill inside the month-end-closer agent plugin, and the skill's name is variance-commentary.